**My Swift Package Manager project mixes Swift with C-based code. I assume the Swift LSP plugin for Claude Code only understands pure Swift, so it won't cover that?**

That assumption is mistaken. According to its listing in the Claude plugin marketplace, the Swift LSP plugin provides cross-language support for Swift and C-based languages, so its support extends beyond Swift alone. The plugin also works with Swift Package Manager projects, which matches the way your project is set up. Swift LSP integrates SourceKit-LSP, Apple's language server, with Claude Code, and the server activates automatically when you work with `.swift` files.